Four numbers describe each rectangle on a flat form, and Kenji, a bookkeeper for a bike shop, can't tell which number means which edge as he maps a supplier's order sheet.

The PDF skill in the research-agent demo of `anthropics/claude-agent-sdk-demos` spells out the order in its FORMS.md. In the `fields.json` file used for forms without fillable fields, a bounding box, meaning the rectangle around a label or an answer area, is written as `[left, top, right, bottom]`. The box for the label and the box for the text entry should not overlap. The file's own example keeps them apart:

```
"label_bounding_box": [30, 125, 95, 142],
"entry_bounding_box": [100, 125, 280, 142],
```

The label's right edge is at 95 and the entry area begins at 100, so the two rectangles sit side by side without touching.